**Q: Checking my read: the litigation-legal chronology skill's warning about reusing discovered documents isn't just an English-law point, and US matters are covered too?**

That reading is correct. The chronology skill in Anthropic's claude-for-legal repository describes the implied undertaking in England and Wales (CPR 31.22), which confines disclosed documents to the proceedings in which they were disclosed unless an exception applies. For the US, it says that protective orders and Rule 26(c) may impose similar restrictions, and its instruction is to check the order. It goes beyond those two systems as well: according to the skill, similar restrictions commonly apply in other jurisdictions, where the local rule should be checked.